**`upstream.tls.include_system_cas` and `upstream.tls.ca_file`**

`upstream.tls.include_system_cas` and `upstream.tls.ca_file` are MCP tunnel proxy settings in Claude Enterprise for routes that use `https://`, such as a route to an OAuth authorization server. Set the first to `true` when the route uses a public certificate authority (CA) or one that you added to the proxy's image:

```yaml
upstream:
  tls:
    include_system_cas: true
```

For any other private CA, set `upstream.tls.ca_file` to a bundle that holds this CA, mounted in the proxy's container. Keep any CA that's already in the bundle.